**Q: In the Cookbook's note-saving tool for Claude, which fields must Claude fill in and which have defaults?**

Only `note` and `author` are required at the top level of the `save_note` tool's `input_schema`, the description of the tool's arguments sent to the Claude API. In the Claude Cookbook Pydantic recipe (April 12, 2024, Python), `note` is a string, and `author` is a nested object that requires both `name` and `email`, the latter marked with the email format. The optional fields are `priority`, an integer from 1 to 5 that defaults to 3, and `is_public`, a boolean that defaults to False. With descriptions omitted, the schema is:

```python
"input_schema": {
    "type": "object",
    "properties": {
        "note": {"type": "string"},
        "author": {
            "type": "object",
            "properties": {
                "name": {"type": "string"},
                "email": {"type": "string", "format": "email"},
            },
            "required": ["name", "email"],
        },
        "priority": {"type": "integer", "minimum": 1, "maximum": 5, "default": 3},
        "is_public": {"type": "boolean", "default": False},
    },
    "required": ["note", "author"],
}
```